**How many reporting endpoints does the Zoom Meetings API have, and do any of them write data?**

The Zoom plugin's Meetings API reference, the file `partner-built/zoom-plugin/skills/rest-api/references/meetings.md` in the anthropics/knowledge-work-plugins repository, lists 23 operations under the Reports tag. None of them uses a write method: all 23 are GET requests. Each path begins with `/report/` and is relative to the base URL `https://api.zoom.us/v2`, so the daily usage report resolves to:

```
GET https://api.zoom.us/v2/report/daily
```

The plugin's file mirrors the official Zoom API Hub OpenAPI document. It advises checking the API Hub operation page for the exact scopes before implementing a call, since scope names are defined per operation.